**Where the login goes after a user approves it**

A help desk technician at a university supports both Mac and Windows laptops. A lecturer tells him that the AWS login page disappeared as soon as she approved in the browser, and she asks where her login is now kept.

The university runs Claude Desktop on 3P (third-party) with Amazon Bedrock, using in-app AWS sign-in through IAM Identity Center. Once sign-in succeeds, the app keeps two items from Identity Center: the access token and the refresh token. It stores both encrypted with the operating system's secure storage, which is Keychain on macOS and DPAPI on Windows. It then dismisses the sign-in page, so what the lecturer saw is normal.

How long she stays signed in across app restarts depends on the **AWS access portal session duration** setting, under IAM Identity Center → **Settings** → **Authentication**.